Asked to cut spending without shrinking prompts or replies, the lead of a cloud-configuration review product compares alternatives to Claude Mythos 5.1, the verification-required model it runs on today.

Claude Fable 5.2 lines up with it on the listed specifications. Both have a 1M-token context window, a 128K-token maximum output on the synchronous Messages API, and adaptive thinking, where the model decides how much to think, always on. Both default to `high` effort on the Claude API and have a June 2026 reliable knowledge cutoff.

The base price is where they part. Claude Fable 5.2 charges $8 per million input tokens and $40 per million output tokens, against $10 and $50 for Claude Mythos 5.1. That is 20% less on each side, so a month of 100M input and 10M output tokens costs $1,200 rather than $1,500.